**Can I point `mcp_servers` at a stdio server on my laptop? I assumed that parameter covered every MCP use case.**

It doesn't cover every case. The `mcp_servers` parameter of the Messages API, part of the beta MCP connector, fits when your Model Context Protocol (MCP) servers are remote, reachable by URL, and you only need their tools. A local server, such as a stdio server, calls for the Anthropic SDK's client-side MCP helpers, functions that convert between MCP types and Claude API types while you run the MCP client yourself. Choose the helpers as well when you need MCP prompts, MCP resources, or more control over the connection with the base SDK.